Some moments in a Claude API workload lose the prompt cache regardless of what the developer does: a new conversation begins, or a compaction has just happened. Scheduling a cache-breaking change at one of these moments avoids paying for an additional break. That is the time to move to another model or alter top-level `effort`. With compaction, wait for the first request afterward and leave the triggering request's settings as they were.